**What usage data does the Claude Science desktop app send to Anthropic, and where in the app does a user agree to it or switch it off?**

The app sends product-usage telemetry, meaning event counts and timings. Conversation content isn't part of it. You won't find an in-app setting for this, and consent comes from your organization's acceptance of Anthropic's commercial terms. Admins can turn it off at the device level with `disable_telemetry = true` at the top of config.toml, above the first line in square brackets, or with the `DO_NOT_TRACK` environment variable. The standalone app has closed (access ended December 16, 2026; January 8, 2027 for Enterprise), and Claude Science is now in Claude.